**My Claude Code mod has theme sound. Will people get blasted with audio the moment they install it?**

No, not the first time. In the Claude Desktop app's Code tab, theme sound starts off, and the user has to turn it on with the speaker button in the session's title bar. Once they do, the setting persists on that device across other sessions and other themes until they turn it off, sign out, or switch accounts. Someone who enabled sound for a different theme will therefore hear yours as soon as it loads. Pick each layer's `gain` (its loudness, from 0 to 1) with that listener in mind. Theme sound needs Claude Code v2.1.329 or later in the Code tab; the terminal, the VS Code extension, and the mobile app play none.